# The Zoom Plugin's Three Workflow Phases Compared

The contribution guide of the Zoom plugin (`partner-built/zoom-plugin` in anthropics/knowledge-work-plugins) recommends a three-phase workflow for contributors who use Claude or another AI assistant on the Zoom Developer Platform Agent Skills.

| Phase | Works with | What it asks for |
|---|---|---|
| Research | Official Zoom documentation, the developer forum | Study the topic, check common issues, find working code examples |
| Drafting | The SKILL.md template | Create the skill with practical code examples, known limitations and gotchas |
| Validation | Official Zoom docs | Cross-check all information, verify code is syntactically correct, ensure links are valid |

Separately, the guide lists five tasks that it says Claude can help with. Research means searching docs, forums and GitHub. Drafting means creating initial skill content from templates. Claude can also generate code snippets, cross-reference skills for consistency, and ensure the markdown is correct.

The phases echo the plugin's skill format guidelines. Those ask for real, working code that developers can use, for documented gotchas (common mistakes and limitations), and for links to official sources with a preference for Zoom documentation.

The guide recognizes three kinds of contribution. Reporting issues covers documentation errors or outdated information, missing use cases or scenarios, and incorrect code examples. Improving documentation covers typo fixes, clearer explanations, missing code examples and updates for new SDK versions. Adding skills covers new use cases, new platform coverage and new integration patterns.